**If I update a user profile through the Claude API, do I have to resend the whole object?**

No. The Claude API's Update User Profile endpoint, `POST /v1/user_profiles/{user_profile_id}`, performs a partial update. You send only the fields you want to change, and every field you leave out of the request stays as it was. A request body that holds just a new name, for instance, changes the name and leaves the access type, metadata and external user details alone:

```bash
curl https://api.anthropic.com/v1/user_profiles/$USER_PROFILE_ID \
    -H 'Content-Type: application/json' \
    -H 'anthropic-version: 2026-10-21' \
    -H "Authorization: Bearer $ANTHROPIC_API_KEY" \
    -d '{"name": "Example User"}'
```

The method is POST, and the profile to change is identified by the ID in the URL path.